A private Slack channel stays unreadable to Claude until a person who is in that channel invites it, and Claude never runs searches over private channels. In channels where it has been added, Claude can both read and post. These rules reflect the visibility of an ordinary workspace member, which is the level of access Claude Tag, the Claude app for Slack, has in a workspace connected to a Claude organization.